A small command-line tool for a brewery-supply wholesaler needs four subcommands for the setups its Claude agents run in: show all, show one, freeze one and remove one. The author keeps mixing up which calls need an identifier.

These setups are Claude Managed Agents environments, handled by `client.Beta.Environments` (beta) in the Anthropic Go SDK. The three calls that act on a single environment share one shape: context, environment ID, then a params struct that may be empty. Only `List` has no ID.

```go
environments, err := client.Beta.Environments.List(ctx, anthropic.BetaEnvironmentListParams{})
env, err := client.Beta.Environments.Get(ctx, environment.ID, anthropic.BetaEnvironmentGetParams{})
_, err = client.Beta.Environments.Archive(ctx, environment.ID, anthropic.BetaEnvironmentArchiveParams{})
_, err = client.Beta.Environments.Delete(ctx, environment.ID, anthropic.BetaEnvironmentDeleteParams{})
```

Each call returns an error to check. The freeze subcommand leaves the environment read-only with existing sessions continuing, and the remove subcommand succeeds only when no sessions reference the environment.